`client.Models.Retrieve` belongs to the Models API in the Anthropic C# SDK and fetches a single Claude model by its ID. The method takes the model ID as a string argument and is awaited. In this example the ID is `claude-opus-5-6`, and the result is stored in the variable `one`:

```csharp
var one = await client.Models.Retrieve("claude-opus-5-6");
```

Its counterpart for enumerating models is `client.Models.List()`.